Gamma and Miro both connect to Claude Design, Anthropic's product for turning ideas into visuals. Gamma says it built its connection with Anthropic "so anything you design in Claude can move straight into Gamma, fully editable." Miro says its connection means a concept can land early on Miro's shared canvas, ready for the whole team to refine and build on together.